**Which TypeScript message goes with which Claude Code launch failure**

Suppose the TypeScript Claude Agent SDK is configured with a path to a script that is present but unable to run, or its `cwd` option names a directory that is missing. Either situation can produce `Claude Code executable at <path> exists but failed to launch`, so both the script and the directory deserve a check. When a launch goes wrong in some other way, outside the executable and native-binary "exists but failed to launch" cases, the SDK falls back to `Failed to spawn Claude Code process: <detail>`.